**Indexing and byte order in `ConvertYUV420ToRGB`**

`ConvertYUV420ToRGB`, the conversion function in the Zoom plugin's Windows Video SDK skill, loops over every pixel of a raw YUV420 frame. For the pixel at column `x` and row `y`, the luma (Y) index is `y * width + x`, and the shared index into the U and V planes is `(y / 2) * (width / 2) + (x / 2)`. Each output pixel takes three bytes, written in BGR order for Windows.

```cpp
int yIndex = y * width + x;
int uvIndex = (y / 2) * (width / 2) + (x / 2);
```